**A colleague swears that an interrupt "kicks" a stuck agent session loose. Would that work on one that's frozen at its spend ceiling?**

No, and it can create extra work. When every thread of a Claude Managed Agents (beta) session is paused at the budget cap, `user.interrupt` is accepted but stops no thread, since none is running. It doesn't show up in the event list either. Only changing or removing the budget continues the session.

The side effect concerns open workflow runs. The interrupt can pause them, as it can at any other time, and a run paused by an interrupt doesn't resume when the budget is updated. You would need to change or remove the budget and then send a `user.message` asking the agent to continue its runs.